**Q: So I built a bunch of live artifacts in Claude Cowork earlier on, and now I hear Cowork makes "standard" artifacts instead. I assume my old ones got deleted or stopped working?**

They weren't deleted, and they still work. Anthropic's claude.com changelog says that live artifacts made before August 19 stay in the Artifacts view and keep working. What changed is the kind of artifact Claude Cowork creates: it now makes standard artifacts, meaning the same artifacts you get elsewhere in Claude, which launched first in Claude Code and are generally available in Cowork. To find a live artifact you made before August 19, look in the Artifacts view, where it remains.